Premium seats are a seat type for Claude's Enterprise and Team plans that Anthropic announced on August 20, 2025. From that date, customers on either plan could upgrade to them. A premium seat includes more usage and Claude Code, Anthropic's coding agent, so the Claude app and the coding agent come together under one subscription.